The Claude IP allowlist can be the reason a Claude Enterprise MCP tunnel gets a 403. If your organization has an allowlist and an egress address is missing from it, tunnel setup fails with 403, or the tunnel client (`tunnel-client`) logs `HTTP 403 Forbidden`. Entries are added by an Owner, meaning someone with the Owner or Primary Owner role. That person adds the egress address of each cluster, host, or forward proxy that the tunnel stack uses.